For every annual report it covers, an investor newsletter publishes a short list of insights and a separate note on the charts. Its developer wants two independent answers from Claude about one file without writing two jobs.

A single Message Batches API call can do this. He encodes the PDF as base64 once, then places the same document block in several requests. Each request gets its own `custom_id` label and its own text prompt. In the Python SDK, with `pdf_data` holding the encoded report:

```python
import anthropic

doc = {
    "type": "document",
    "source": {"type": "base64", "media_type": "application/pdf", "data": pdf_data},
}
prompts = {
    "insights": "Extract 5 key insights from this document.",
    "charts": "Describe the trend shown in each chart.",
}

client = anthropic.Anthropic()
message_batch = client.messages.batches.create(
    requests=[
        {
            "custom_id": name,
            "params": {
                "model": "claude-opus-5-6",
                "max_tokens": 1024,
                "messages": [
                    {"role": "user", "content": [doc, {"type": "text", "text": prompt}]}
                ],
            },
        }
        for name, prompt in prompts.items()
    ]
)
```

Both answers are retrieved after the batch's asynchronous processing ends.